While reading logs, an IT administrator at a university lab finds an error message that matches nothing the cloud provider would write: `capability_rejected: prompt_too_long`. The lab's Claude Code users connect through Claude apps gateway, Anthropic's self-hosted gateway, and he suspects that a misconfiguration is garbling the provider's errors.

The message is intended. Claude apps gateway substitutes stable `capability_rejected:` tokens for cloud providers' error wording, and `capability_rejected: prompt_too_long` is one of them. Most of Claude Code's automatic retry logic recognizes a rejection by matching the error message, so a gateway that rewrites errors normally breaks recovery, even with the status code intact. A message that carries one of these tokens is the exception: Claude Code still recognizes the error. If the lab puts another proxy in the path, that proxy should pass these error bodies along unmodified.